The recruiting team at a manufacturer has a packaged Claude workflow for drafting interview guides. It is useless to anyone else, and their admin, Mei, doesn't want it cluttering the view of engineers and plant staff.

In Claude Enterprise, the setting that lets members create and use skills applies organization-wide, so Mei can't attach that setting to recruiting alone. Distribution, however, can attach to a group. The workflow is a skill, a folder of instructions, scripts, and resources. Mei's route is to have the skill bundled into a plugin, a package that installs skills together with other components, and to assign that plugin to the recruiting group. Only that group then sees it. The plugin can't give recruiters a connector or capability that their groups don't already include.